**After updating an agent on Bedrock, I expected `created_at` to show when the new version was made. Is the timestamp wrong?**

It is correct. In Claude Managed Agents on Amazon Bedrock (beta), `created_at` records when version 1 of the agent was created, and it is identical on every version. The time a given version was written is in `updated_at`. The agent object that Create Agent (`POST /anthropic/v1/agents`) returns also has `type: "agent"` and a unique `id` that begins with `agent_`. Some fields can be null: `archived_at` is null as long as the agent is not archived, and `description` and `system` (the system prompt) stay null until you set them.